Mei left a refactoring session running on her desktop and followed it from the Claude app. Partway through, she wanted to try a second approach while keeping the original session. Claude Code 2.1.273, released on September 15, 2026, added the ability to fork a session from the Claude app. The condition was how the session had been started: with the `--remote-control` flag, or with the `/remote-control` command.

```bash
claude --remote-control
```

With a session started that way, Mei could fork it from the Claude app. The fork did not move to the cloud: it ran as a background session on her own computer.